**Q: What are `pattern` and `changed_validated`? Saw them while debugging lost reasoning on Claude.**

They are hint fields in the `anthropic-thinking-prefix-mismatch` response header, which some Claude Messages API responses carry when a replayed `thinking` block fails the preserved-thinking check. `pattern` describes the shape of the edit, in the same words used by `prefix_diff.py`, the script that diffs consecutive requests. `changed_validated` gives the first changed path in the request. The detail (kind, pattern and changed path) is provided only for blocks your own organization created; for other blocks the header carries only the bare fact. Anthropic has not published this header and it may change or stop without notice, so use the fields as leads only.